When a user asks to "check if we've seen this company" or to "draft founder email", the request matches the trigger phrases of a private equity skill published by Anthropic. The requests "find companies", "source deals" and "outreach to founder" are on the same list. All five phrases appear in the description of the deal-sourcing skill, which is part of the GitHub repository anthropics/financial-services.